An architect diagramming a ski-resort booking assistant wants a fixed arrow showing where model requests travel. She is comparing Amazon Bedrock and Google Cloud and needs to know what each lets her choose.

Amazon Bedrock offers two endpoint kinds for Claude Sonnet 4.5 and later. Global endpoints use dynamic routing, while regional endpoints give guaranteed data routing. A fixed arrow on Bedrock therefore means a regional endpoint; a global one leaves the route dynamic. That choice is stated for Claude Sonnet 4.5 and later, so she confirms her model falls in that range.

Claude Models on Google Cloud (Google managed) has three endpoint types: global, multi-region and regional. The multi-region type is the extra option compared with Bedrock's pair, so her comparison lists two choices under Bedrock and three under the Google-managed offering.